**Do batch requests need my own retry for schema compilation errors?**

*For direct calls with Claude structured outputs, I retry on the compile-time 429 and 529. What happens to those same requests inside a batch?*

The Claude API does the retrying for you. A request with a JSON output schema can hit two errors at the compilation step, before Claude runs: a 429 `rate_limit_error` with code `schema_compilation_rate_limit_exceeded`, when your organization has used up its share of compile time, and a 529 `overloaded_error`, when the API is busy compiling schemas.

In a batch, the API keeps retrying such a request until the batch expires. Expiry is the boundary for those retries, so they don't continue indefinitely.